Dragonboat is a plugin listed in the Claude marketplace at claude.com/marketplace/plugins/dragonboat. Its listing describes its purpose as running "agentic PDLC with Dragonboat's live operating context." That operating context covers eight areas, which the listing names in order: strategy, insights, investments, products, portfolio, roadmaps, delivery and outcomes. The listing page carries an "Add to Claude" button for the plugin.